After every edit to an agent session, a university IT developer's dashboard makes a second request to refresh what it shows. She wonders whether the reply to the edit already has the data.

It does contain the session. Update Session, the beta Managed Agents endpoint of the Claude API (`POST /v1/sessions/{session_id}`), returns a `BetaManagedAgentsSession` object with HTTP 200. The example response includes `id`, `agent`, `archived_at`, `async_tools`, `budget`, `created_at`, `environment_id`, `metadata`, `outcome_evaluations`, `resources`, `stats`, `status`, `title`, `type`, `updated_at`, `usage`, `vault_ids` and `deployment_id`. The value of `type` is `"session"`. A shortened version looks like this:

```json
{
  "id": "sesn_011CZkZAtmR3yMPDzynEDxu7",
  "budget": null,
  "metadata": {},
  "status": "idle",
  "title": "Order #1234 inquiry",
  "type": "session",
  "updated_at": "2026-03-15T10:00:00Z"
}
```

Her dashboard can read fields such as `title` and `status` from this response.